A brief from the competitive-brief skill in Anthropic's Marketing plugin begins with an executive summary. That summary has two elements: an overview of the competitive landscape in 2-3 sentences, and a key takeaway. The takeaway names the user's biggest opportunity and the user's biggest threat. Competitor profiles follow the executive summary as the second part of the brief.